A smart-home agent condenses its history on a timer. Occasionally the timer fires just after Claude has asked a thermostat tool for a reading, and the Claude API rejects the summarizing call.

The timing is the cause. On-demand compaction (beta `compact-2026-09-04`, requested with `"compaction": {"type": "summarize"}`) cannot run in the middle of an unanswered tool call. If the last assistant turn in the compaction request is still waiting on a tool result, the request is rejected.

The agent has to send the results first. In practice the timer should only mark compaction as due. The agent finishes the thermostat call, returns the result to Claude in a normal request, and then compacts exactly the `messages` of a sent request in which the last assistant turn's tool calls have their results. That request uses the beta header and the conversation's model, `system`, `tools` and `thinking` settings.